An access token minted through a Claude API workload identity federation rule is capped at the smaller of the rule's configured lifetime and twice the assertion's remaining validity, with a floor of 60 seconds on that cap. With 3600 configured and 600 seconds of assertion validity left, the cap is 1200 seconds; with 20 seconds left, it is 60. The configured value, allowed between 60 and 86400, is replaced by sending `token_lifetime_seconds` to the beta Update Federation Rule endpoint.